`ip-clause-review` is a skill in the ip-legal plugin, also called the IP Counsel plugin, in Anthropic's GitHub repository anthropics/claude-for-legal. It reviews the intellectual property clauses of an agreement: assignment, ownership, license grants, warranties and indemnities. Its description says to use it when reviewing IP terms in employment, consulting, statement-of-work (SOW), vendor or licensing agreements, when someone asks to check assignment language or license scope, or when an agreement with IP provisions is pasted or attached.